Flat-pack furniture instructions get rewritten into plain steps by a Claude API service. The engineer behind it has an eval and wants the cheapest setup that is still good enough, but she hasn't decided what "good enough" means.

That decision comes first: a model × effort staircase walk needs a quality floor registered before the search begins. She then lays out a grid whose rows are model tiers ordered by capability and whose columns are effort notches from low to high. Quality rises, weakly, along both axes, so the cells that clear the floor form an upper-right region. Cost rises with effort within each row, which puts the cheapest acceptable cell near that region's lower-left boundary. The walk enters at the top-left cell and moves monotonically along that boundary. Across tiers, measured cost bands can overlap, so she compares costs by measuring them.